A game developer, Tomás, notices that his agent conversation went wrong partway through. The opening messages about level layout were good, and he would like to try again from there without carrying the later detour along.

`forkSession()` in the TypeScript Agent SDK copies a session's transcript into a new session, and its `options.upToMessageId` parameter branches from an earlier point. The copy runs up to and including the message with that `uuid`. The value can come from `getSessionMessages()`, which reads a past transcript, or it can be a `uuid` that he set on a streamed `SDKUserMessage`.

```typescript
import { forkSession, getSessionMessages } from "@anthropic-ai/claude-agent-sdk";

async function branchEarly(sessionId: string) {
  const messages = await getSessionMessages(sessionId);
  return forkSession(sessionId, { upToMessageId: messages[5].uuid });
}
```

Without `upToMessageId`, the whole transcript is copied. If the value matches no message in the transcript, `forkSession()` throws.